A developer maintains a recipe-planning app that calls Claude from forty places in its code. She wants each request to appear in her traces, and she dreads wrapping all forty calls in timing code.

None of those calls has to change. The Anthropic SDK has stable OpenTelemetry support and can emit a span, a trace record of one operation, for each request it sends. The piece that makes this work is the tracer provider: the OpenTelemetry object that creates spans and passes them to an exporter, which sends them onward. The Anthropic SDK uses whichever tracer provider the application registers.

In Python, given a configured provider object named `provider`, registration is one statement:

```python
from opentelemetry import trace

trace.set_tracer_provider(provider)
```

Her forty `client.messages.create(...)` calls stay exactly as written, and their spans go through her own exporter.